A growth marketer for a meditation app suspects that the store screenshots could convert better. She has five ideas for changing them, and she knows that trying all five together would leave her unable to tell which one mattered.

The screenshot-ab-test skill in the AppScreens plugin for Claude plans and sets up A/B tests and campaign pages for app store screenshots. An A/B test compares a current version against an altered one, called the variant. The skill chooses the one change to test and then builds the variant, which suits a marketer who has more ideas than a single experiment can hold. Setting the test up with Apple carries a condition: with AppScreens connected, the skill can create an Apple product page optimization test. The plugin's Appscreens connector, which connects to api.appscreens.com, is included alongside the skill.